**Credentials for `anthropic_service_account` and the federation types**

`anthropic_service_account`, `anthropic_workspace_service_account`, `anthropic_federation_issuer`, `anthropic_federation_rule` and `anthropic_federation_rule_workspace` call endpoints that need an `org:admin` token. On the Claude API, the Anthropic Terraform provider gets one from a federation profile whose rule has the `org:admin` scope, or from a login created with `--scope org:admin`. API keys don't qualify: both the Admin API key and the workspace-scoped Developer API key are turned down for these types.